**Announcing 50 of 100 on an MCP request**

To report that a long-running request has reached 50 out of 100, a Model Context Protocol (MCP) sender sets `progress` to 50 and `total` to 100. It repeats the token given in the initial request, here `"oivaizmir"`, as `progressToken`, and it can add status text such as "Reticulating splines..." in `message`. Under version 2026-07-28 of the specification, these params are sent in a JSON-RPC 2.0 notification with the method `notifications/progress`.

```json
{ "jsonrpc": "2.0", "method": "notifications/progress", "params": { "progressToken": "oivaizmir", "progress": 50, "total": 100, "message": "Reticulating splines..." } }
```